**Building a skill by demonstration: Record a skill in Claude Cowork**

In Claude Cowork, a feature called Record a skill lets a user teach Claude a task by showing it. The user records their screen while walking Claude through the work, and Claude produces a skill from that recording. The skill repeats the user's steps, and Claude can run it again afterward.

The method divides the labor between the person and Claude. The person supplies the demonstration, and Claude does the authoring. Because Claude builds the skill from what was recorded, the user is not required to write a skill file, and no hand-written prompt is needed either.

A recording can carry two kinds of information. The first is the screen recording itself, which shows the steps being performed. The second is the user's speech, if the user chooses to talk while recording. Spoken commentary gives Claude extra context on two points: what the user is doing, and the reason for doing it.

Constructing the skill involves more than capturing the steps. While Claude builds the skill from the recording, it also determines which tools and integrations that skill uses. Identifying them is Claude's part of the process, alongside turning the demonstration into something repeatable.